**Am I right that Lotte Homeshopping planned to take AI beyond quality assurance?**

Yes, that was the stated direction in Anthropic's case study on Lotte Homeshopping's use of Claude. Oh Ju-young of Lotte Homeshopping said: "We're transforming AI from a support tool to the primary engine of our quality systems." Oh Ju-young also made a forecast about areas outside QA (quality assurance): "What begins in QA will soon enhance everything from broadcast production to customer service." That second statement was a prediction. At the time, Moni, the company's Claude-powered assistant, handled partner inquiries and test validation, and the company was working toward AI driving complete quality processes from beginning to end.